Hours of manual analysis become minutes, according to one cybersecurity entry in the Powered by Claude directory on claude.com. The entry credits a Claude-powered AI security assistant with giving security teams faster threat detection, deeper investigation, and confident response. These results are claimed in the listing of the company that delivers the assistant, Uptycs.